Diego is wrapping Claude in a chat bot for his data team. When the agent needs approval to use a tool, there is no terminal for anyone to type yes or no into, so he wants his own Python function to make the decision.

The Python Agent SDK defines the shape of that function as `CanUseTool`, the type alias for tool permission callbacks: `Callable[[str, dict[str, Any], ToolPermissionContext], Awaitable[PermissionResult]]`. The callback takes three arguments. `tool_name` names the tool being called, `input_data` holds the tool's input parameters, and `context` is a `ToolPermissionContext` with additional information. Its result is awaited and must be a `PermissionResult`, the union `PermissionResultAllow | PermissionResultDeny`.

```python
async def can_use_tool(tool_name, input_data, context):
    if tool_name == "Read":
        return PermissionResultAllow()
    return PermissionResultDeny(message="Only reading is approved here")
```